**Which graph tools work for science standards**

Science standards get no results from the Learning Commons Knowledge Graph's learning-component and progression tools. Calls to `find_learning_components_from_standard` and `find_standards_progression_from_standard` are accordingly excluded when Claude differentiates a science lesson. What remains is a set of three: `find_standard_statement` resolves the standard, `find_curriculum_lessons` locates the lesson, and `find_materials_for_lesson` fetches its materials. That tool list is set by the science call sequence of `k12-lesson-differentiation`, one of the skills in the anthropics/k12-teacher-skills repository.